**Worked example: launching a recipe app with the demo agent**

Suppose a developer opens Claude Code in the archived Anthropic repository riv2025-long-horizon-coding-agent-demo and types "get started". The repository's CLAUDE.md treats that, like a greeting or "help", as a cue for onboarding; a specific task would have bypassed it. The developer chooses a new project called `recipes`.

Claude Code asks about the app, stack, key features, pages and data models. The developer keeps the suggested React + Vite + Tailwind frontend and Lambda + DynamoDB + CDK backend. Dropping Vite would have meant editing the `deploy-preview.yml` build step, dropping Lambda would have needed a new deploy workflow because `deploy-infrastructure.yml` assumes CDK + Lambda, and dropping DynamoDB might have required VPC config in the CDK stack.

From `prompts/BUILD_PLAN_TEMPLATE.md`, Claude Code writes `prompts/recipes/BUILD_PLAN.md` and revises it until approved. `EXAMPLE_TEST.txt` and `DEBUGGING_GUIDE.md` in the same folder are optional.

Launch mirrors the deployment of Canopy, the demo app, which starts with `make deploy-infra` and `make show-config` for the ECR URI. The image is rebuilt because prompts are baked into it:

```bash
aws ecr get-login-password --region us-east-1 | docker login --username AWS --password-stdin <ECR_URI>
docker build --platform linux/arm64 -t <ECR_URI>:latest .
docker push <ECR_URI>:latest
make update-runtime-env PROJECT_NAME=recipes
make get-runtime   # poll until "status": "READY"
make reset
```

Triggering also follows Canopy's pattern. There, `gh issue create` opens "[MVP] Canopy Build", asking for the app as specified in BUILD_PLAN.md; here the issue refers to the recipe project. A rocket reaction goes on the issue, and the workflow is started:

```bash
gh workflow run "Agent Builder" --repo KBB99/riv2025-long-horizon-coding-agent-demo -f issue_number=<ISSUE_NUM>
```